The Breezing connector gives Claude several actions beyond reading data from Breezing, the crypto accounting software. Claude can lock closed periods, and it can start calculations of balances and of net gain or loss. It can also generate token reports and account reports. Finally, Claude can trigger the sync that runs from Breezing to the user's accounting platform.